Where an error happens determines how the TypeScript reference custom tool loop for Claude Managed Agents (beta) reacts. Mid-stream, any failure is logged and followed by a reconnect, since a timed-out stream may throw a runtime's own error type. During connection the rule is stricter: a 404 or a non-API error is thrown, whereas an `Anthropic.APIError` with 408, 409, 429, a 5xx code or no status at all is tried again. Every new attempt follows a 1-second wait, after a `finally` block closes the old stream with `stream?.controller.abort()`.